**Q: Our worker may shut down while a long generation is paused, and a different process will finish it later. Is saving the token enough?**

The token alone won't do. For Resumable Messages (Claude API beta, header `resumption-2026-10-08`), where a paused assistant turn continues in a later request, persist these items:

- The request itself, since resuming means sending it again.
- The complete blocks that the turn has produced so far.
- The most recent `container` ID, if a response returned one.
- The last resumption token, from `stop_details.resumption`.

Store any incomplete text as well. It is your fallback if you end up having to continue the turn with no token. Schedule the follow-up with the token's lifetime in mind, because it expires after 24 hours.